A Google Cloud project ID is what Anthropic's Verification Portal asks for when you start a link, and the project number isn't the value to enter there. The roles reverse once the project is linked. From that point the portal lists the project by its project number, not by the ID that you typed, so use the number to recognize the linked project.